**Amazon Bedrock Mantle as a provider for Claude Desktop on 3P**

Amazon Bedrock Mantle is the Anthropic-native API surface of Amazon Bedrock. Claude Desktop on 3P (Claude Desktop configured for third-party inference) can reach Claude models through it. Mantle differs from the standard Amazon Bedrock provider in two ways. It speaks the Anthropic Messages API directly, and it authenticates with a bearer token instead of the AWS SigV4 credential chain. As a result, the device needs no AWS CLI, no named profile and no IAM Identity Center setup.